A recruiting firm adds a skill called `interview-notes` to its hiring plugin, and the upload is refused with a `409` each time the developer retries. Months earlier, an administrator had set up an organization skill with the same name.

The Claude Enterprise Plugins API reports this clash as `409 skill_name_taken` from `POST /v1/organizations/plugins/{plugin_id}/versions`. It occurs when the plugin is in the library marketplace and the new version adds a skill whose name matches an organization skill's name.

Two fixes are available. The developer can rename the skill in the plugin's files and upload again, or the firm can remove the organization skill in claude.ai and keep the name for the plugin. This error differs from a `409` with no `error_code`, which means that another upload or a served-version change is in progress and should be retried shortly.